# On-demand runners in Claude Code self-hosted environments

A self-hosted environment runs Claude Code cloud sessions on your own infrastructure through a runner process that you deploy. The feature is in public beta on Team and Enterprise plans. Runners can form a fixed fleet, or they can be booted on demand, one per session.

On-demand mode adds a component called the orchestrator, a separate and stateless subcommand. It polls Anthropic for spawn requests, and one request exists for each session that is queued with no runner available. For every request it executes your `spawn-runner` hook, which submits a workload to your platform, such as a Kubernetes Job, an EC2 instance or a Nomad dispatch.

```bash
claude self-hosted-runner orchestrator \
  --environment-secret-file /etc/claude/environment-secret \
  --hooks-dir /etc/claude/hooks
```

The hooks directory must hold an executable script named `spawn-runner`. The orchestrator runs `${hooks-dir}/spawn-runner` once per spawn request. The script submits its work asynchronously, does not wait for the runner to boot, and has to return within `--hook-timeout`, which is 60 seconds by default.

This arrangement changes where secrets live. In a fixed fleet, each runner host holds the environment secret and also executes user sessions. If the hook starts every runner on a different host from the orchestrator, the environment secret stays on the orchestrator host alone, away from user sessions. A spawned runner is given a single-use work order, which registers exactly one runner and then expires.

Since nothing is remembered between polls, two or more orchestrator replicas can serve the same environment for availability. The server lets exactly one replica claim each spawn request. Every replica must be started with an identical `--expected-spawn-seconds` value.